"Secure the Advantage: A CISO's Guide to Agentic AI" is an on-demand webinar from Anthropic aimed at security leaders. Its featured speaker is Jason Clinton, Deputy CISO at Anthropic. Anthropic presents the session as a working framework for how security leaders should think about agent governance, meaning the oversight of AI systems that can take actions on their own, and says that it goes beyond any single product.